Loading documentation for eight languages and two API surfaces all at once would fill Claude's context with material that a given task does not need. For a Go project doing batch processing on the Messages API, Claude therefore reads only what is relevant to that language, that surface and that task. A Claude Managed Agents (beta) project would draw on the Managed Agents material instead. The `claude-api` Agent Skill works this way, and the approach is called progressive disclosure.